**Local environment editor: where it opens**

The local environment editor in Claude Desktop's Code tab holds environment variables, and it opens from the gear icon on the environment selector's entry for your own computer. The gear on a saved environment is a different control. When the selector sits under the prompt box, hover over the first entry under **Local**, which is your computer, and click the gear if one appears. When the selector sits above the prompt box, hover over **Local** and click its gear. If the under-the-box entry shows no gear, the editor is unavailable and you need another way to set the variable.